A plant controller sees a finding that has moved on to the next stage of a workflow. Was it signed off, or is it still somebody's working draft? The fact that it moved forward doesn't tell him, and he would rather not guess.

The Claude for Manufacturing plugin, published in anthropics/claude-plugins-official, treats approval state as part of the payload rather than an assumption. This is rule 8 of its handoff contracts, which define the data one skill emits and another consumes. Where a chain of skills gates before a handoff, meaning approval comes before the data is passed on, the contract carries who approved it and when. The purpose is that a consuming skill must be able to tell an approved determination from a draft one without inferring it from context. The approver and the time are recorded in the payload itself.